**Q: I want to log the code that the agent writes to orchestrate its tool calls. Which event type carries it in Claude Managed Agents with async tools?**

None does. With async tools on, the agent writes scripts that call its tools, and Anthropic's servers run them, but no event shows a script. Your client doesn't execute the scripts either.

What you can log is each call that runs, because every one has its usual events. A custom tool call, for example, appears as `agent.custom_tool_use`, and your answer to it is a `user.custom_tool_result`. Build the log around those per-call events, and answer each call when its event arrives, since the session stays `running` while anything else can continue.